A two-person web agency has to add video chat to a client's site. One partner wants ready-made pieces that need little code; the other would rather design every button and tile herself. They want to know whether Zoom's custom video kit supports both approaches.

According to the `build-zoom-video-sdk-app` skill in the Zoom plugin for Claude (Anthropic's knowledge-work-plugins repository), the Zoom Video SDK gives full control over the UI and offers two options on the web. The first is the UI Toolkit, a low-code set of pre-built React components. The second is a custom UI, which the developer builds using the SDK APIs. The partner who wants less code would pick the UI Toolkit, and the partner who wants to shape the whole interface would write her own against the SDK APIs.